Browser sign-in never finished in the pilot that Amara, an identity engineer at a university, was running for a third-party (3P) deployment of Claude Desktop. Her identity provider refused to register a redirect URI containing `127.0.0.1` and accepted only `localhost`.

Claude Desktop v2.110.0 (2026-09-15) added `redirectHost` for organizations in this position. The key was added in three places for 3P deployments: `bootstrapOidc`, `inferenceGatewayOidc` (interactive gateway sign-in), and `inferenceVertexWorkforceOidc` (Vertex workforce sign-in). Amara's users sign in to a gateway interactively, so she sets `redirectHost` to `localhost` inside `inferenceGatewayOidc` and registers the `localhost` redirect URI with her provider. The default remained `127.0.0.1`, which means she has to set the key herself. An organization whose provider accepts `127.0.0.1` has nothing to change.